A product manager wants to understand how agents could answer from a distilled set of documents, but she does not plan to install or run anything.

She can open `distill_documents_into_knowledge_wiki.ipynb`, the notebook of the knowledge-wiki quickstart in anthropics/claude-quickstarts. Every cell ships with the real output from the recorded run, so it reads top to bottom as a worked case study without running anything. A developer who does run it also goes top to bottom.

Besides building the wiki and asking it questions, the notebook checks what ran against the platform's records and measures what a question costs with the wiki and without it. It also points to the dreaming cookbook for keeping the wiki current from the agents' transcripts.